**Taking a project name first, then asking for configuration**

To set up a project whose name the user already knows, a Claude Code slash command can read that name from its first positional argument and ask about everything else interactively. The line `Setup for project: $1` picks up the name, and the remaining options are collected with the AskUserQuestion tool, which shows questions with explained choices. The frontmatter that supports this is:

```markdown
---
argument-hint: [project-name]
allowed-tools: AskUserQuestion, Write
---
```

This pattern is the "Arguments for known values" example in the interactive-commands reference of the command-development skill, which ships in the plugin-dev plugin of anthropics/claude-plugins-official.